In the hillclimb/v2 schema for `state.json`, the file an adapter hands to the renderer that builds an eval's `report.html`, a `Metric` object describes one thing every example is graded on. Its `id` is required and serves as the key under which scores appear in `scores{}`. The `label`, `scale` and `better` fields are optional.

```ts
{
  id:      string,
  label?:  string,
  kind:    "binary" | "float" | "judge",
  scale?:  number,
  better?: "higher" | "lower",
}
```